Python SDK 1.13.0 or later is required to get types for dynamic workflows in Claude Managed Agents (beta). Those types cover the `multiagent_20261001` block, through `BetaManagedAgentsMultiagent20261001Params`, and the `workflow_run.*` events. A project on any older release of the Claude Python SDK has to upgrade to use them, and that includes projects still on a 0.x version. Casting values so that the older release accepts them is not a substitute.